# Reply to a client: custom tools on Microsoft Foundry

Dear Priya,

You asked whether your order-lookup tool can run with Claude on Microsoft Foundry, and whether your engineers should build it for Managed Agents.

The tool can run there. Custom tools, meaning tools that your team defines itself, are available on every Claude model through the Messages API, and Microsoft Foundry is one of seven platforms that offer this. The other six are the Claude API, Amazon Bedrock, Amazon Bedrock (bedrock-runtime), Claude Platform on AWS, Claude Models on Google Cloud (Anthropic managed) and Claude Models on Google Cloud (Google managed).

Managed Agents is a different matter. Custom tool support in that API is listed for four platforms: the Claude API, Amazon Bedrock, Claude Platform on AWS and Claude Models on Google Cloud (Anthropic managed). Foundry is not among them, and neither are the bedrock-runtime and Google managed options. Plan for the Messages API.

For your engineers, the Messages API cycle has three parts. They put the tool definition in the request's `tools`. Claude's response then carries any call as a `tool_use` block. Their code runs the lookup and returns the answer as a `tool_result` block in the following request.

Should you later adopt one of the four platforms and choose Managed Agents, all three parts change. The declaration moves onto the agent, with `type` set to `"custom"`. Calls reach your code as `agent.custom_tool_use` events, and an allowed call is answered with a `user.custom_tool_result` event. Keeping the lookup logic apart from this exchange would leave less to rewrite.

Best regards,
Tomás